Check which Anthropic organization you are working in before you save a workspace with an Amazon S3 bucket selected, create a workspace with that bucket, or send an attach request through the API. The first of these to happen (for the API, the first attach that succeeds) commits the bucket, its name, its key, and its roles to that organization. Don't count on a second Anthropic organization using them for customer-owned storage later. In the Enterprise Frontier Safeguards beta, this tie should be regarded as permanent.